Only the first half of a computer use task happens once: the application submits `computer_toolset_20260801` with a prompt, and `claude-opus-5-6` answers with desktop action calls when it assesses that they can help. The second half repeats. The application executes the calls in order and reports results through the Claude API, and the model continues from those results until the task is complete. These are the third and fourth of four steps, and their repetition with no user input is known as the "agent loop".